The permission screen is the page on your site where a person allows an OAuth client, such as Claude, access to their account with you. It is always shown in sign-up from a connector, a flow in the signing in with Claude beta. If the person declines there, your authorization server redirects the browser to the `redirect_uri` in Claude's authorization request. The redirect includes the `state` from that same request and `error=access_denied`. No redirect is sent if you saved Claude's request more than 30 minutes earlier.